A developer who needs to diagnose a user's setup on the client side and score its readiness has a different need from one who wants to join a meeting or session. The probe-sdk skill, part of the Zoom plugin in Anthropic's knowledge-work-plugins repository, separates the two. For the first need, covering device, network and browser capability, it points to the Zoom Probe SDK, and it excludes meeting or session join from that SDK's use.